**A token in the response that isn't the customer's**

The back end of a video-captioning tool saves any token that comes back after a customer approves the app. It labels that value as the customer's credential and plans to send it with later Claude API requests. The app still asks customers for `org:billing_attribution`.

That logic is wrong for this scope. In Linked billing, the beta Claude Platform feature that lets customers pay for Claude usage through their own Claude organization, `org:billing_attribution` is deprecated. When a customer approved only that scope, the code exchange that follows the approval does return an `access_token`. The value isn't a customer's own access token, and it must not be used as one.

The tool should consider which scope the customer approved instead of trusting the presence of the field. For customers with only the deprecated scope, the back end bills as the app's operator service account.